**Q: Porting from a homegrown notes system, where we prompted "read your notes before starting." Should that line come along to the Claude API memory tool?**

Leave it behind. The memory tool lets Claude keep files under `/memories` between conversations. Whenever it is listed in a request's `tools`, the Claude API appends its own instruction to the system prompt. That text begins "IMPORTANT: ALWAYS VIEW YOUR MEMORY DIRECTORY BEFORE DOING ANYTHING ELSE." Step 1 of its protocol tells Claude to use the `view` command of the `memory` tool to check for earlier progress. The tool entry in this Python request is enough to trigger it, and no beta header is required:

```python
import anthropic

client = anthropic.Anthropic()

message = client.messages.create(
    model="claude-opus-5-6",
    max_tokens=2048,
    messages=[{"role": "user", "content": "Continue the migration plan."}],
    tools=[{"type": "memory_20250818", "name": "memory"}],
)
```

Your application still has to run the `view` request and return the result.